**A conversation about picking effort for a shipping-cost calculator on Claude Opus 5.6**

Two engineers were reviewing a quoting tool built on the Claude API. It used adaptive thinking, which lets Claude decide on every request whether to think and for how long.

"I want quotes back quickly, so I chose `low` effort and asked for just the number," said the first.

"At `low`, Claude thinks as little as possible and skips thinking where speed matters most," her colleague replied. "Your prompt adds a risk, though. When Claude Opus 5.6 is asked for only a number at `low` or `medium` effort, it occasionally skips steps and miscalculates."

"So moving to `medium` wouldn't fix it?"

"The warning covers both levels. `medium` gives a moderate amount of thinking and can skip it on routine questions. The fix is to have the model work out its calculations."

She asked what the upper levels would give her. He explained that `high` makes Claude think on most requests that gain from it and think deeply on complex ones. Above that, `xhigh` thinks more readily and deeply than `high` and is meant for long exploration, while `max` goes furthest, with no length limit apart from `max_tokens`.

"Some quote sessions are long cached conversations," she said. "Most turns are easy, and then a customer brings a hard multi-leg shipment."

"Per-message effort is the tool when the right depth changes partway through a cached conversation. Before changing anything else, remember the baseline: Claude thinks as much as the request and the model's default effort call for. Keep that until your own tests show too much or too little thinking."